**Q: I'm planning a usage report from the List Sessions call alone, since each Bedrock session entry should include all of its token counts. Will that work?**

Only if input and output tokens are all you need. In the list of Claude Managed Agents sessions on Amazon Bedrock (beta), usage is a `BetaManagedAgentsBedrockSessionListItemUsage` object. It gives cumulative token usage for the session, but it contains the input and output token counts only, not the full set. Reading the other counts requires retrieving each session:

```
GET /anthropic/v1/sessions/{session_id}
```

A report that covers every count would call GET `/anthropic/v1/sessions` to find the sessions and then retrieve them one by one.